**Setting up a replacement phone**

Gareth drives a delivery van and cracked his iPhone beyond repair. On the new one, he can't see the stop counter and weather tile that Claude made, and he is about to describe them to Claude all over again.

He doesn't need to. Home Screen widgets made with Claude for iOS (beta on Pro, Max, and Ultra; iOS 26.4 or iPadOS 26.4 or later) come back when the Claude app is opened after moving to a new device, reinstalling the app, or signing in again.

Two things to expect: what he entered earlier is gone, so the old stop count won't return, and some setup may need repeating. Gareth may have to add the widgets to the Home Screen again and tap "Allow" again, the step that lets a widget use a connected app, location, Claude, or an outside website.